**Design intent of MCP server requests**

SEP-2260 (2026-02-16) describes Model Context Protocol (MCP) server requests as reactive, nested within other MCP operations. Sampling lets a server request LLM assistance while it processes a tool call, resource request or prompt. Elicitation lets it gather additional user input needed to complete an operation. List roots lets it identify shared storage locations.